`answer_query_advanced(query: str, db: SummaryIndexedVectorDB)` is the Level 3 answering function in the Claude Cookbook guide "Retrieval augmented generation" (published July 2, 2024), written in Python with the `anthropic` library. It first calls `retrieve_advanced`, which searches the vector database and re-ranks the hits with Claude. It then places the query and the re-ranked context in one prompt, sends that prompt to Claude and returns the reply text through the helper `get_text`.

```python
def answer_query_advanced(query: str, db: SummaryIndexedVectorDB):
    documents, context = retrieve_advanced(query, db)
    prompt = f"""..."""  # query, context and instructions
    response = client.messages.create(
        model="claude-haiku-5-5",
        max_tokens=2500,
        messages=[{"role": "user", "content": prompt}],
    )
    return get_text(response)
```